To get a mapped and tabulated answer about U.S. places, a user can simply state the question in everyday words. An agent then does the research and assembles the result as a project made up of a map and a table, and every answer links to the complete version of both. This is the workflow that MAIA, the geospatial research engine in the Claude marketplace, describes, and the linked map and table are in MAIA itself.